**Q: Did the Model Context Protocol's move to JSON Schema 2020-12 for tools break compatibility?**

Not at the wire level. SEP-2106, a Final Standards Track proposal for the Model Context Protocol (MCP) created on 2026-01-06, loosens three tool fields to JSON Schema 2020-12: `inputSchema` (the schema for arguments), `outputSchema` (the schema for results) and `structuredContent` (the machine-readable result). It describes this change as wire-format backward compatible.

That label comes with nuances, and they depend on which side of the connection is older. A client updated for the proposal works with both old and new servers. An old client may break against a new server that returns arrays or primitives, or that uses composition keywords in `inputSchema`. SEP-2106 is preserved as a historical record of the accepted design, so the current MCP specification and its changelog hold the authoritative requirements.